# Planning memo: a rarely used, sandbox-only tool in the Claude API

**Need.** An astronomy club's assistant has a user-defined tool that returns moonrise times for one date. It is seldom needed, and when it is, code should loop over many dates in the code execution sandbox. Requests currently declare `code_execution_20260521`.

**Proposed properties on the tool definition:**

```json
"allowed_callers": ["code_execution_20260120"],
"defer_loading": true
```

**Callers.** `allowed_callers` is an array of permitted callers. The value `"code_execution_20260120"` admits code running in a `code_execution_20260120` or later sandbox. With `"direct"` absent, Claude is guided to call the tool only from code execution. Should members later want one-off lookups made by the model in a `tool_use` block, adding `"direct"` to the same array opens both routes.

**Version string.** The array says `20260120` while the request says `20260521`, and that is fine. The Claude API accepts both `"code_execution_20260120"` and `"code_execution_20260521"` as caller values and treats them as interchangeable, so either code execution tool version satisfies either value.

**Loading.** `defer_loading: true` keeps the definition out of the initial system prompt. It is loaded on demand when the tool search tool returns a `tool_reference` for it, and that load leaves an existing prompt cache entry intact. The cache breakpoint (`cache_control`) must go on a tool that isn't deferred.

**Considered and left out.** `eager_input_streaming` is available here because the tool is user-defined, the only kind that accepts it: `true` enables fine-grained input streaming and `false` keeps standard buffered streaming. A single date is a short input, so the plan doesn't enable it. `strict: true` is also omitted, since a user-defined tool can't combine it with a code execution caller.